A machine-learning engineer wants to build an internal question-answering bot and thinks of filling its search index with Thomson Reuters material that the legal team retrieves in Claude. The Usage Terms on the CoCounsel Legal connector's listing page rule this out.

Users must not use Thomson Reuters content to train, fine-tune, or improve any AI or machine-learning model. They also must not use it as a knowledge base, index, embeddings store, or retrieval or inference source for any AI system, and the terms name retrieval-augmented generation as included. The engineer's index falls under the second restriction even though no model would be trained. Both restrictions apply whether the content is used directly or through any tool, agent, model, or interface, including a model context protocol (MCP) connection.